A tool call that arrives from the Claude API without its required parameters, or is otherwise invalid, usually points to a shortage of information about how the tool should be used. While you are still developing, the preferred fix is on the definition side: rerun the request after writing more-detailed `description` values in the tool definitions you send.